**Integration examples in the zoom-cobrowse-sdk skill**

The `zoom-cobrowse-sdk` skill, a reference skill in the partner-built Zoom plugin for Claude (GitHub repository anthropics/knowledge-work-plugins), includes an integration example for each side of a Zoom Cobrowse SDK session. `examples/customer-integration.md` gives a complete customer-side implementation by CDN and by npm. `examples/agent-integration.md` shows agent setup patterns by iframe and by npm. npm therefore appears on both sides, while the alternative to it differs.